**Q: We block Marketplace apps across our domain. Do I have to open everything up to give staff Claude in Google Docs?**

You don't. A Google Workspace admin has two ways to enable Claude for Google Workspace, the beta sidebar for Docs, Sheets, and Slides.

- **Allowlist it.** In the Google Admin console, go to Apps, Google Workspace Marketplace apps, Settings, and set Marketplace access to "Allow users to install and run only allowlisted apps." Then add Claude under Apps list, Allowlist app. Users install it themselves afterward.
- **Admin install it.** A super administrator clicks "Admin install" on the Claude Marketplace listing and installs it for everyone or for certain groups or organizational units. This works even while user installs are blocked.